**A hook or MCP server stops authenticating after HIPAA is applied**

Hooks and MCP servers launched by Claude Code can lose the ability to authenticate once the HIPAA configuration, unified or earlier, is applied to a Claude Enterprise organization. The cause is that processes started by Claude Code, shell commands included, no longer receive the credentials Claude Code itself uses to reach Anthropic. `ANTHROPIC_AUTH_TOKEN` is among the values stripped from their environment, and so is `ANTHROPIC_API_KEY`, which is why a server or hook that reads that key fails.